A friend on a Team plan already has Claude Sheets, but my company is on Enterprise and I can't find it. I thought an admin had to switch it on for us first. Am I remembering that properly?

You are. The Claude Sheets beta, announced on November 10, 2026, is on all paid Claude plans and works on web, desktop and mobile, but the default differs between those two plans. Team plans have it on by default, which matches what your friend sees. On Enterprise plans it stays off until an admin turns it on, and the place to do that is Organization settings > Artifacts.